Over 100 customers, a quarter of the Fortune 100 among them, had been working with Anthropic on a zero data retention offering that at first covered only a company's own internal use of Claude. Anthropic gave those figures on December 17, 2026, and said that customers like Blitzy, Grok Build, and Harvey had been using a private beta to extend the offering to the customers they serve. The program in question is Enterprise Frontier Safeguards (EFS).